**Q: What data does /alts-brief collect on each position?**

For every alternative investment a client holds, the `/alts-brief` skill in Anthropic's Claude for Financial Advisors plugin gathers two kinds of information. The descriptive part covers the fund or product name, the manager, the strategy (private equity, private credit, real estate, hedge fund and so on) and the structure, meaning a drawdown commitment versus an evergreen or interval fund. The numeric part covers the commitment amount, the called-to-date amount (how much of the commitment has been called so far) and the net asset value (NAV), each with its own as-of date. The skill also records the unfunded commitment that remains. These fields come from the connected alts platforms (iCapital, Addepar or CAIS), a fund document, or the advisor.